**Test page versus live listing: what each one proves**

A connector with sign-up enabled (part of the Signing in with Claude beta) can show the **Continue with Claude** dialog box in two places: its test page on claude.ai, and its public listing once Anthropic has turned the dialog box on. The two differ in who sees it.

| | Test page | Live listing |
| --- | --- | --- |
| When it shows the dialog box | At each click of **Connect** or **Test again** | When the connector is added, with exceptions |
| Enterprise accounts | Can see it | Don't see it |

For a listing test, pick a Free, Pro, Max, or Ultra account that lacks both the connector and an account in your product, and use a browser logged out of your product. The pages after **Continue with Claude** should match those from the test page. On failure, ask Anthropic support to switch the dialog box off while you repair the cause.

A listing test can show no dialog box for ordinary reasons:

- The tester holds the connector already and finished signing in to your product. Removing and re-adding it restores the dialog box.
- The server was added as a custom connector, or the button reads **Reconnect** or **Re-authorize**.
- An admin manages how members sign in, or the connector is being added for a whole Team organization, whose members see the dialog box at their first connection.
- The connector shows a form before connecting, such as a region picker. Such a connector can also lack a test button in the Console.

To rerun as a new user, remove the connector, delete the test account in your product, and log out.